**Two settings some organizations must strip from migrated requests**

For most migrations to Claude Fable 5.2, strict tools and JSON outputs are recommended replacements for forced tool choice. One group of organizations has to do the reverse, deleting `strict: true` and `output_config.format` and adding validation code for tool input and model output. These settings make up structured outputs, which worked for that group on Claude Opus 5 and are unavailable to it on Claude Fable 5.2. The group is organizations with customer-managed encryption keys, abbreviated CMEK.